Which media setting is invalid can be read from a Zoom RTMS status code between 18 and 39. For audio, 18 is params, 19 content type, 20 sample rate, 21 channel count, 22 codec, 23 data option and 24 send rate. For video, 25 is params, 26 content type, 27 codec, 28 resolution, 29 data option and 30 FPS. For deskshare, 31 is params, 32 content type, 33 codec, 34 resolution and 35 FPS. Params and content type are 36 and 37 for transcript, 38 and 39 for chat. The Zoom plugin for Claude lists code 17, invalid media params, as `STATUS_INVALID_MEDIA_PARAMS`.